`displayName`, `allowedHosts`, `pathPrefixes`, `readOnly` and `lastUsedAt` are how the Java and PHP SDKs write the Claude Tag Bundle credential fields `display_name`, `allowed_hosts`, `path_prefixes`, `read_only` and `last_used_at`. The C# and Go SDKs capitalize the first letter, as in `DisplayName`, `AllowedHosts`, `Auth` and `ID`. Java and PHP part ways on ID fields: Java has `bundleId` and `bundleCredentialId`, PHP has `bundleID` and `bundleCredentialID`, and C# and Go have `BundleID` and `BundleCredentialID`. The Claude Tag API is in beta for Claude Enterprise organizations only.